Two colleagues at a ferry operator disagree about whether anyone ever requested the safeguards program for their crew-rostering tool on Claude Models on Google Cloud (Anthropic managed). One suggests filing a fresh request to be safe.

The Verification Portal can settle it. The label on its **Enterprise Frontier Safeguards** card shows where the company stands with this beta feature:

- **Apply** means the company still has to apply for Enterprise Frontier Safeguards (EFS).
- **View** means an application was already submitted. If the application's page offers **Finish setup**, clicking it leads to the terms. Without that button, the company waits for the decision.

Neither label helps if the portal won't open at all, or if these cases don't account for the missing access. Then the next step is to ask the Anthropic account team or to contact Anthropic support.